"If we don't support the operation, we just filter it out," says the author of a hiking-hut availability checker. Its browser code covers a handful of operations, and the conversation breaks whenever another one is requested.

Claude's browser use tool (`browser_toolset_20260801`) has 27 member tools, or browser operations, by default. If `claude-opus-5-6` names one that the app never implemented or has disabled, that block needs an error result, because the API rejects a request that leaves a call unanswered. In Python, the dispatcher ends by raising:

```python
raise ValueError(f"Unknown or unimplemented member: {name}")
```

The loop over the turn's blocks converts the exception:

```python
except Exception as err:
    result["content"] = f"Error: {err}"
    result["is_error"] = True
    failed = True
```

Setting `failed` stops the later calls in that turn from running, and they are answered as not executed.